# Reading an OSS Scanner Report

OSS Scanner is an opt-in service from Anthropic that scans eligible open-source projects, regularly and in depth, using Anthropic's strongest models, including Claude Mythos. Projects that join do not pay. This passage describes the reports that the service produces and how much weight they can carry.

A report has up to three parts. The first is a self-contained reproducer, meaning something that demonstrates the problem on its own. The second is an explanation of the vulnerability. The third is a candidate patch, which is included only when there is one. The reproducer and the explanation appear in every report; the patch is conditional.

The route a report takes from scan to maintainer matters for how it should be read. Reports come directly from the model, and there is no human review or triage in between. According to Anthropic, this has a benefit and a cost. The benefit is that scans are faster and more frequent. The cost is that a given report can be wrong.

Suppose a core maintainer, the person who enrolled the project with a pull request to the OSS Scanner repository on GitHub, receives a report that includes a patch. The explanation says what the vulnerability is, and the reproducer shows it. Since no human has checked the finding, the maintainer cannot assume that the report or its patch is correct.